For a crossword-hint app, a developer keeps a README table of every API option in use, copying the platform's official labels beside each one. A newly added request field that explains why cached prompts get missed still has blank cells.

That field is the `diagnostics` object on `/v1/messages`, which turns on cache diagnostics in the Claude Messages API. Its data-handling labels are:

| Item | Status |
| --- | --- |
| Zero data retention (ZDR) | Eligible (qualified); restrictions apply to Covered Models |
| HIPAA | Not eligible |

Shortening the first row to "eligible" would drop both the qualifier and the Covered Models restriction, so the table should keep the full wording. The detail attached to the ZDR status is that prompts and Claude's outputs are not stored, while a fingerprint of cryptographic hashes and token-count estimates is retained briefly for comparison with the next request.